The `httpx2` package is where custom HTTP-layer objects come from when Python code uses version 1.0 or later of `anthropic`, the Python SDK for the Claude API. Timeouts, clients, transports and limits that a developer builds by hand belong to this package, because the SDK runs on it. An import alias keeps the familiar spelling:

```python
import anthropic
import httpx2 as httpx

client = anthropic.Anthropic(
    timeout=httpx.Timeout(60.0, read=5.0, write=10.0, connect=2.0),
)
```

The same kinds of object taken from the older `httpx` package are either rejected by the SDK or cause a failure at request time.